**Q: We're seeing 429s with `schema_compilation_rate_limit_exceeded`. How long do we back off?**

Use the time given in the `retry-after` header of the response, and retry once it has passed. The Claude Messages API returns `schema_compilation_rate_limit_exceeded` with HTTP status 429 when the JSON schemas in your request can't be compiled at the moment. The usual cause is that your organization has reached its schema compilation limit, although that is not the only possible cause. That limit belongs to the organization. The error's `details` object has the type `SchemaCompilationRateLimitExceededErrorDetails` and repeats the same `error_code`.